Recovery from `schema_compilation_rate_limit_exceeded` in Claude structured outputs takes one of two forms: retry later, or send fewer different JSON output schemas. This code accompanies a 429 `rate_limit_error` once an organization's share of compile time is gone, which sending many different schemas can cause. From then on, even a previously compiled schema can fail the same way. Amazon Bedrock and Claude Models on Google Cloud (Google managed) return a 529 error for this case. A 529 `overloaded_error` caused by a busy schema compiler calls for retrying later.